**Comparison: Taktile Agent tools and Case Management tools in the Taktile connector**

Taktile's connector for Claude, listed in the Claude marketplace, lets a user inspect and update their Taktile Agents and look up and update cases in Taktile's Case Management. The two areas have separate tool families. Every tool name starts with an area prefix and a double underscore, so agent tools begin with `agents__` and case tools begin with `case_management__`. Other prefixes in the connector include `ai__` and `audit__`.

| Kind of action | Taktile Agents | Case Management |
|---|---|---|
| Create the main object | `agents__create_agent` | `case_management__create_case` |
| Retrieve or list | `agents__list_agents`, `agents__get_agent_version` | `case_management__get_case` |
| Change existing work | `agents__update_agent`, `agents__update_agent_version` | `case_management__add_case_comment`, `case_management__complete_case_task` |
| Create a version | `agents__create_agent_version` | `case_management__create_template_version` |

Versions feature heavily among the agent tools. Besides those in the table, the connector offers `agents__duplicate_agent_version`, `agents__list_agent_versions` and `agents__list_agent_versions_depending_on_flow`, so agent versions can be created, copied, read, updated and listed.

Case Management's tools reach beyond the individual case to queues and templates. A queue is created with `case_management__create_queue`, and a template with `case_management__create_template`. The versioning tool shown for this area, `case_management__create_template_version`, is named for a template, whereas the versioning tools under `agents__` are named for versions of an agent.